In the TRES Finance plugin for Claude Code, the `tres-export-3rd-party-contacts` skill asks the TRES GraphQL query `accountTxsSummary` for `totalCount` and for six fields on each result: the address identifier, its display name, inflow and outflow transaction counts, and inflow and outflow fiat values. The selection set reads:

```graphql
totalCount
results {
  accountIdentifier
  displayName
  inflowTxCount
  outflowTxCount
  inflowFiatValue
  outflowFiatValue
}
```